**My Agent Skills description grew quite a bit while I was tuning it. There's no real cap on length, right? It's just a YAML string.**

There is a cap. The Agent Skills specification enforces a hard limit of 1024 characters on the `description` field in `SKILL.md` frontmatter, so when you apply your optimized text, count it and verify that it comes in under 1024.

Your situation is common, because descriptions tend to get longer as you revise them to fix triggering failures. A few sentences to a short paragraph is usually the right size. Agents load the name and description of every available skill at startup, so concise descriptions also keep that context from bloating when many skills are installed.